**Auto-connect with your identity provider** (`oauth.enterpriseManaged`) also affects people who already signed in to a managed MCP server with a click. In Claude Desktop 20.24353.0 or later, such a user is moved to the account that the identity provider names, which can be a different account. Claude Desktop tries the move after the user starts the app, signs in to the app, or opens the list of connectors, unless the server is in use. If the move doesn't work, the user stays connected with their own account and Claude Desktop offers **Reconnect**.